**Q: When is the current-versus-proposed comparison not even offered?**

The portfolio-rebalance-review skill in Claude for Financial Advisors tells Claude neither to offer nor to run Step 4b, its performance comparison of the current portfolio against the proposed one, in three situations:

- Step 2b, the analytics step, didn't run. The exception is when the advisor has since agreed to the portfolio save that Step 2b needs, in which case Step 2b runs first.
- The advisor asked for analysis only.
- Step 4, the rebalance prep, produced no changes worth comparing. A household that is in band across every sleeve, for example, has no proposed book to compare against.